**Walkthrough: one transcript from first write to permanent removal in an EFS bucket**

Follow a single object under `transcripts/` in a customer-held Amazon S3 bucket that was created with the Enterprise Frontier Safeguards (EFS) CloudFormation template for Claude Platform. Every step goes through the IAM role `anthropic-efs-${RoleDigest}-transcripts`.

**Assuming the role.** Anthropic must supply the matching `sts:ExternalId`. This customer's stack has a user profile ID, so the value is `anthropic-efs:${OrganizationId}:${UserProfileId}`. A stack with no user profile ID expects the shorter `anthropic-efs:${OrganizationId}`. The review role checks the external ID in the same way.

**Writing.** The session carries source identity `anthropic-efs-transcripts`, a label for its job, and calls `s3:PutObject` under `transcripts/*`. The policy allows the call only when it asks for SSE-KMS (`aws:kms`), names the stack's key by full ARN, and includes `If-None-Match`. The first two conditions put every transcript under that key. The third makes S3 turn down a write when the name is already taken.

**At rest.** The role has no grant to read the object back. Writing, listing and permanently deleting transcripts are within its reach; reading one is not.

**Removing.** Deletion happens in a session with a different identity, `anthropic-efs-transcripts-removal`, which may call `s3:ListBucketVersions` and `s3:DeleteObjectVersion` for `transcripts/*`. The trust policy restricts who can open that session:

```yaml
- Sid: OnlyNamedRolesMayRemove
  Effect: Deny
  Principal: {"AWS": "*"}
  Action: sts:AssumeRole
  Condition:
    ArnNotEquals:
      aws:PrincipalArn: ["arn:aws:iam::804820989669:role/anthropic-storage-broker-transcripts"]
    StringEquals:
      sts:SourceIdentity: anthropic-efs-transcripts-removal
```

Any principal other than Anthropic's `anthropic-storage-broker-transcripts` role is denied when it asks for the removal identity.